Project tag timing affects what a Usage and Cost Analytics API report by project tag (beta, Claude Enterprise) shows. Each piece of usage counts toward the value that its claude.ai project had when the usage occurred. Setting a tag later doesn't move the earlier usage, and neither does changing or removing one. For that reason, put the tag, such as `cost_code` with the value `CC-4410`, on a project before work starts in it.